After noticing odd activity on a payments-provider account, the developer of a fitness-class marketplace wants to take that provider's key away from several agents that are in the middle of their jobs.

On Claude Managed Agents (beta), the key is stored as a credential in a vault. Archiving or deleting the credential, or the whole vault, removes the secret from running sessions with no restart. Allow for a delay before that takes effect.

Three gaps remain. The sessions continue to run, so send each one a `user.interrupt` event. Any token that an agent already obtained using the secret is still sitting in its sandbox. And if the key might be exposed, rotate it at the service that issued it, which here is the payments provider.